When an organization has customer-managed encryption keys (CMEK), checking the shape of a model's JSON or tool calls falls to the application. That holds for Claude Fable 5.2 and for Claude Mythos 5.2, as it does for Claude Fable 5.1. Requests from that organization should drop the setting for JSON outputs, `output_config.format`, along with the setting for strict tool use, `strict: true`. The feature that covers both, structured outputs, isn't available for these models under CMEK.